The `user.interrupt` event stops the model response of a Claude Managed Agents (beta) session immediately, although a tool call that is already running can complete first. Send it by itself. On Claude Models on Google Cloud (Anthropic managed), it is still needed after Google Cloud access has been revoked, because the session keeps running through a revocation. Two limits apply: the interrupt ends no workflow run, and it does not undo anything the agent already did or sent.